When details extracted from a client meeting go into a prep document, they are checked against the CRM, whose household record serves as the book of record. No one meeting's extraction is taken as authoritative, and the meeting-intelligence tool only adds color. The stated reason is that Zocks lacks a household object and knows a household only as "the people who usually meet together." The rule is headed "Household is a relationship, not a record" in `/pre-meeting`, a skill in Anthropic's Claude for Financial Advisors plugin.